Token scope in Resumable Messages (beta) describes who may use a resumption token, the value that lets a later request continue a stopped turn. The general rule restricts a token to the organization and workspace that received it. Claude Models on Google Cloud (Google managed) substitutes a single unit for both of those: the Google Cloud project. A token returned to one project is therefore usable only by that project, and a different project cannot send it to pick up the turn.